**Checking every subagent result with a second wave**

To get a verdict on each parallel subagent's output, wait for the first wave to finish and then send one verification prompt per result through the identical code path. Anthropic's orchestration-mode example for the Claude API (Python SDK, model `claude-opus-5-6`) does this without building a separate verifier pipeline. Workers and verifiers share a single thread pool, and both are journaled, meaning a prompt whose result was recorded on an earlier run is not recomputed. This fan-out-then-verify sequence lives in the function `run_workflow`, whose inner `run_one` calls `journaled(prompt, lambda: run_subagent(model, prompt))`.

```python
with concurrent.futures.ThreadPoolExecutor(max_workers=MAX_CONCURRENT) as pool:
    results = list(pool.map(run_one, subtasks))  # wave 1
    verify_prompts = [
        verify_prompt_for(task, result) for task, result in zip(subtasks, results)
    ]
    verdicts = list(pool.map(run_one, verify_prompts))  # wave 2
```